When someone wants to specify a new feature or process for the Model Context Protocol (MCP) and lay out the reasoning for it, the document they write is called a Specification Enhancement Proposal (SEP). Whoever authors it must gather consensus and keep a record of the opinions that disagree. To alter the rules of this proposal procedure itself, a contributor has to submit a SEP of the Process type.